**Which skills ship with the OneSignal plugin, and is there a sequence?**

The OneSignal plugin for Claude Code includes three skills, and they run in order: setup, then credentials, then verify. Setup installs the OneSignal SDK and adds a debug-only verification helper. Credentials walks you through the console steps for Apple APNs keys, Firebase Cloud Messaging, web push, email DNS records and SMS senders, and uploads the keys it can. Verify comes last and confirms on OneSignal's side that a message was actually delivered. You don't need to name a skill to start one, since Claude picks the right skill from your description of what you want.